**Q: WiX Stores Sales & CRO - Automations.app: how many skills, and covering what?**

Ten skills, according to the plugin's listing in the Claude marketplace. The listing says they cover these areas of a Wix Stores shop:

- mobile conversion rate optimization (CRO)
- product pages
- checkout drop-off
- coupon profitability
- spin-to-win and exit-intent popups
- embedded signup forms
- email marketing

Among the skills named on the listing are `wix-stores-audit`, `wix-stores-cro-experiments`, `wix-stores-discount-profit-calculator` and `wix-stores-email-automations`. The starting point for the plugin's audit is a Wix Stores URL, which it examines to find what is costing the store sales.